**Q: One of my matters had its conflicts check overridden, and the litigation-legal portfolio report keeps flagging it every run. I take it that flag stays until someone clears it by hand?**

Correct. The `/portfolio-status` skill in Anthropic's claude-for-legal litigation-legal plugin flags "Conflicts bypassed (override active)" whenever `conflicts.override.by != null`. That flag never auto-clears, and it remains until it is manually cleared.

It is separate from the skill's other conflicts check. A matter is listed under "Conflicts unresolved" when `conflicts.status in [pending, not-run]` and `status != closed`, meaning the check is pending or has not been run on a matter that is still open. The override rule carries no such condition on status.